"Set benchmarks for the progress that matters to you" is a part of AI Fluency for Scientists (beta) on Claude Academy. It points out that new models come out often and that their public scores say little about your own work. It gives you a repeatable way to measure whether AI is getting better at the tasks you care about and to decide in advance what you will do when it is. You leave with your own benchmark.